The Unity plugin is Unity's official plugin for Claude Code, and it has a listing on the Claude marketplace at claude.com/marketplace/plugins/unity. It ships a set of curated skills, and Unity groups their purpose under three headings: game development, monetization, and performance optimization. The plugin comes from Unity itself, and it is meant for use on Unity projects in Claude Code.